# Troubleshooting: errors from the Claude API's Download Eligibility List endpoint

**Applies to:** `GET /v1/user_profiles/eligibility_lists/{eligibility_list_id}/content`, a beta endpoint (header value `platform-efs-attestation-2026-11-05`) that returns the file of one eligibility list version and is open only to platforms that Anthropic has approved for it.

**First step: read the error code.** The HTTP status alone does not identify the problem, because two different failures share status 404. The specific code is the value of `error.details.error_code` in the response body.

| Status | `error.details.error_code` |
|---|---|
| 404 | `eligibility_list_file_retired` |
| 404 | `eligibility_list_not_found` |
| 503 | `authorization_check_unavailable` |

**You see `eligibility_list_file_retired`.** The file belonging to the version you asked for has been retired. List the versions again, pick the newest one, and download that.

**You see `eligibility_list_not_found`.** Among the eligibility list versions that your organization can read, none has the ID you sent. The wording covers two situations: an ID that matches nothing, and an ID outside what the organization can read. Check the value placed in the path.

**You see `authorization_check_unavailable`.** This code arrives with HTTP status 503, not 404, so a handler that looks only for 404 responses will miss it.

**You see none of these codes.** The endpoint can also return the general HTTP errors that any Claude API method can return, so a failure does not always carry one of the three codes above.